# Comparing the three empty-configuration cases in reg-feed-watcher

The reg-feed-watcher skill, part of the regulatory-legal plugin in Anthropic's claude-for-legal GitHub repository, checks regulatory feeds and reports what is new. It depends on three settings: the watchlist (which regulators to follow), the materiality threshold (the user's definition of what matters) and the feed configuration (which sources to pull). All three come from one file, `~/.claude/plugins/config/claude-for-legal/regulatory-legal/CLAUDE.md`.

A required value counts as missing when it is empty or still reads `[PLACEHOLDER]`. The skill instructs Claude to name the missing value in the output, specifically rather than generically. When the relevant values are filled in, Claude is told not to mention configuration at all.

| Missing setting | Does the run continue? | What Claude is told to do |
|---|---|---|
| Watchlist | No | Stop, explain that feeds can't be pulled without knowing which regulators to watch, and ask for at least one regulator. |
| Materiality threshold | Yes | Use the default materiality tiers and append a note saying the defaults were used. |
| Feed configuration | Yes | Run only the free Federal Register API and append a note saying no direct RSS or paid feeds are listed. |

Only the empty watchlist halts the work. The other two gaps have a fallback, so the user still receives output along with a note disclosing which fallback applied.

Each of the three messages points to the same two remedies. The user can edit the plugin's CLAUDE.md directly, or rerun the setup interview:

```
/regulatory-legal:cold-start-interview --redo
```

That command is offered for adding a regulator, tuning thresholds and adding feeds alike.